**How much context Claude Opus 5 accepts**

Claude Opus 5 works with a context window of 1M tokens. That figure is the default and also the maximum, so the window a developer starts with is already the largest the model offers. Throughout the window, three behaviors stay consistent: instruction following, tool calling and reasoning.